**Reading an eligibility list with AWS credentials**

With an AWS access key ID, secret access key, session token, region and workspace ID, a platform that Anthropic has approved can read one eligibility list version through Claude Platform on AWS:

```bash
curl https://aws-external-anthropic.$AWS_REGION.api.aws/v1/user_profiles/eligibility_lists/$ELIGIBILITY_LIST_ID \
    -H 'anthropic-version: 2026-10-21' \
    -H 'anthropic-beta: platform-efs-attestation-2026-11-05' \
    --aws-sigv4 "aws:amz:$AWS_REGION:aws-external-anthropic" \
    --user "$AWS_ACCESS_KEY_ID:$AWS_SECRET_ACCESS_KEY" \
    -H "x-amz-security-token: $AWS_SESSION_TOKEN" \
    -H "anthropic-workspace-id: $ANTHROPIC_AWS_WORKSPACE_ID"
```

The region appears twice, in the hostname and in the signing string. The key pair goes to `--user`, while the session token and workspace ID go in headers. This is the AWS form of the beta Get Eligibility List call.